**Q: When I use Claude for Manufacturing at my desk it can ask me things, like which dates I want. What happens when the morning report runs at 4am and nobody's there to answer?**

A: The unattended run is written to ask nobody anything. An attended run might ask which date range to cover, or which export to use when several are present. The unattended run instead takes the production-day range from the `## Plant context` block and says which it used.

The plugin's scheduling document gives the reason: a run that blocks on a question produces nothing. It treats that as worse than a partial report, because nobody finds out until the meeting.